**Can the login code go?**

The developer of an internal recipe-costing tool for a bakery chain has put its MCP server behind an MCP tunnel so that Claude Enterprise members can use it. He now wonders whether the tunnel covers everything and whether he can delete the server's OAuth sign-in.

The security model for Claude Enterprise MCP tunnels is the reference for that question. It has two halves: what a tunnel protects, and what remains. He should read both before removing anything.

Some boundaries are already clear. A server certificate identifies his proxy, the component that connects to MCP servers, to Anthropic. The proxy connects only to allowed address ranges, which by default are the RFC 1918 private ranges. With OAuth, each member signs in to the MCP server, because auto-connect with Enterprise Managed Auth doesn't work through a tunnel.